# Troubleshooting: the Admin API rejects a bucket attach

**Context.** You use Enterprise Frontier Safeguards (EFS, in beta) and sent `POST /v1/organizations/workspaces/{workspace_id}` to attach your Google Cloud Storage bucket as customer-owned storage. The request failed.

**First step.** Read `error.details.error_code`. For every code below, the failed request changed nothing unless the `message` lists changes that were saved.

**Problems with the bucket**

- `storage_verification_failed`: follow the instructions in `error.details.failed_checks`. Talk to your Anthropic account team before registering another bucket.
- `storage_not_attachable`: either the bucket has not been activated, or `external_storage_id` does not identify an External Storage (Anthropic's record of a bucket) in your organization. Activate the bucket or fix the ID, then retry. When the `message` gives some other reason, contact your account team.
- `storage_profile_mismatch`: bucket and workspace need matching user profiles, or neither may have one. The `message` says what to do.

**Problems with Anthropic Human Review**

- `human_review_on_with_external_storage`: an attach alone leaves Human Review on. Set `inference_data_privacy.human_review` to type `disabled` within the attach request itself.
- `approval_required`: turning Human Review off needs Anthropic's approval, so obtain it.

**Problems at the organization level**

- `baa_confirmation_required`: the organization has a Business Associate Agreement (BAA). Turn on EFS in the Claude Console and select the checkbox about protected health information.
- `workspace_policy_violation`: the organization's policy refuses the request. One example is a policy that requires Anthropic Human Review. Change the policy before trying again.